After an update, Lucía noticed that her long Claude Code sessions were being compacted where they used to keep growing. Her setup uses a model ID that Claude Code does not recognize.

Claude Code 2.1.223 (August 6, 2026) explains the difference. That release changed auto-compact, the feature that compacts a conversation automatically, so that sessions on unrecognized model IDs stay within the context window Claude Code assumes for them. Earlier versions let such sessions grow past the assumed window.

If Lucía prefers the earlier behavior, she can restore it by setting one variable:

```
CLAUDE_CODE_DISABLE_UNKNOWN_MODEL_WINDOW_ENFORCEMENT=1
```

With that set, a session on an unrecognized model ID is again allowed to grow beyond the assumed context window.